**Carrying information from one Claude conversation to the next**

An application on the Messages API may want Claude to save something during one conversation and read it back in a later one. Claude can do this with a directory of memory files, using the memory tool. Developers who want to write nothing but the storage layer, leaving the tool's interface and the tool-use loop to the SDK, can use the memory tool helpers.